The Executive Summary is part I of the investment committee memo format set out by the ic-memo skill in Anthropic's anthropics/financial-services repository. It runs to 1 page. On that page it gives the company description, the deal rationale and the key terms, then the recommendation with headline returns, and finally the top 3 risks together with their mitigants.